**Which ID goes into a Managed Agents tool confirmation, the session's or the tool's name? And is the verdict a boolean?**

Neither of those IDs, and not a boolean. The `user.tool_confirmation` event in Claude Managed Agents (beta header `managed-agents-2026-04-01`) points at the paused event. Take the `id` of the `agent.tool_use`, `agent.mcp_tool_use` or `agent.custom_tool_use` event that showed `"evaluated_permission": "ask"`, and copy it into `tool_use_id`. The session ID belongs in the URL, `/v1/sessions/$SESSION_ID/events`.

The verdict goes in `result`, a string with two possible values, `allow` and `deny`:

```json
{ "type": "user.tool_confirmation", "tool_use_id": "sevt_abc123", "result": "allow" }
```

Base the value on a human's decision or on a rule that you wrote yourself. For runs with no one present, the value to send is `deny`.